Three financial years of history, read-only access, per-customer outstanding balances with at-risk flags and standard payment terms: that is how Anthropic's invoice-chase skill, part of the Small Business plugin, describes what MYOB offers. Sending is not among its abilities. For that reason, every payment reminder sourced from MYOB takes one of two other paths, going through the owner's mail connector or being handed back as copy.